The first sign-in under a profile does slightly more on disk than later ones in the `ant` CLI for the Claude API. Any run of `ant auth login` saves credentials in a JSON file named after the profile. The first run for that profile also creates a second file with the same name in another folder. For the `default` profile, the two paths are `credentials/default.json` and `configs/default.json`; in general they are `credentials/<profile>.json` and `configs/<profile>.json`.